**Q: I'd love to keep my MCP tools simple. Couldn't my booking server just use the person's latest event, or look the event up by its name?**

Both shortcuts can fail. Suppose Ana starts planning a team offsite, then a client workshop, and then asks Claude to add room 3 to the offsite. A server that defaults to the most recent event books room 3 for the workshop. Looking up by name is unreliable too, because two events can have the same name.

Use a handle, the MCP (Model Context Protocol) specification's term for an ID that your server returns when a tool creates a record. Each event gets its own handle, and that handle never changes. Claude knows from the chat which event Ana means, so it sends the handle for that event and your server doesn't have to guess.